The release checklist for a language-flashcard generator has one line about networking: "sandbox pod started, so name lookups are blocked." Its author relies on the fact that pods refuse to start when they can reach a forbidden address.

That shortcut falls short. Self-hosted Claude Managed Agents on Kubernetes does run startup checks in each sandbox, but they can miss cluster DNS access that comes from a network policy, such as one giving DNS to all pods. A sandbox can therefore start normally while code inside it can still send data out in lookups.

The checklist should call for the DNS checks described in the documentation inside the release archive, run at install time and again whenever network policies change. For `closed` and `gateway` modes, it should also confirm that any policy granting cluster DNS excludes pods labeled `anthropic.com/role: sandbox`.